A QA analyst at an online bookstore worries that a small prompt edit could break the store's assistant unnoticed. He wants tests built on the shop's real products, plus a check in the build pipeline.

The commerce-builder plugin for Claude Code, from the anthropics/commerce-agents repository, offers one command that builds the eval suite:

```text
/author-commerce-evals
```

It produces three pieces: a runner, the first ten cases written against the user's own catalog, and a replay gate for CI. The bookstore's cases therefore use its own titles. The command does not repeat the setup interview; it reads the `## Commerce agent decision record` section that `/scaffold-commerce-agent` or `/review-commerce-agent` wrote to the project's `CLAUDE.md`. The plugin's README adds one ongoing duty for the analyst, which is to re-record after every prompt, skill, or runtime change.